**Declaring what a skill is called and what it does**

Before its instructions, a skill states its name and describes itself. A notebook-audit skill kept in a GitHub repository for Claude Managed Agents (beta `managed-agents-2026-04-01`) starts like this:

```yaml
---
name: cookbook-audit
description: Audit an Anthropic Cookbook notebook based on a rubric. Use whenever a notebook review or audit is requested.
---
```

The instructions follow the closing `---` line. Sessions on Anthropic-hosted `anthropic_cloud` environments discover such skills in the mounted repository's root `.claude/skills/` directory. The opening block holding `name` and `description` is the YAML frontmatter of `SKILL.md`.